**Code review: keep-alive step for a Claude Fable 5.2 assistant**

The change adds a shell step that keeps the 5-minute prompt cache warm on the Claude API while a user is away for several minutes. The submitted line builds the body to send:

```bash
jq '.max_tokens = 0' last_request.json
```

**Approach: approved.** Cache reads on Claude Fable 5.1 and Claude Fable 5.2 cost 0.025x the input price, compared with 0.05x on Claude Opus 5.5 and Claude Sonnet 5.5 and 0.1x on Claude Haiku 5.5. A keep-alive request, which replays the previous request to refresh the cache's lifetime and returns no output, costs little more than that read. In Anthropic's tests on Claude Fable 5.2, keep-alive cost about 4.5% to 19% less than the 1-hour cache. The 1-hour cache won only with a 45-minute pause before every turn, by about $0.12 USD on a session of 5 bug reports. Revisit the choice if pauses start running toward an hour with few exceeding it.

**Required fix: drop `stream`.** The assistant streams its replies, and a `max_tokens: 0` request cannot stream. Use this filter, which leaves the cached prefix unchanged:

```bash
jq '.max_tokens = 0 | del(.stream)' last_request.json
```

**Thinking: no change needed.** The assistant uses the default adaptive thinking of Claude Fable 5.2, which is accepted alongside `max_tokens: 0`.

**Add a comment for future maintainers.** The API rejects a `max_tokens: 0` request that sets `thinking.type: "enabled"`, structured outputs or a forced tool choice. If the assistant adopts any of the three, remove this step and use the 1-hour cache duration for that workload.